Activities, opportunities, contacts and notes are the subjects named by the tools through which Claude works with Redtail, Orion's CRM. Four names concern activities: `redtail_add_activity`, `redtail_get_activity`, `redtail_search_activities` and `redtail_list_activity_reference_data`. Three concern opportunities: `redtail_add_opportunity`, `redtail_search_opportunities` and `redtail_list_opportunity_reference_data`. Contacts appear in `redtail_get_contact` and `redtail_search_contacts`, and notes in `redtail_create_note`. These ten make up the Redtail half of the tool list of the Orion plugin for Claude.